An administrator named Gareth wants his MCP server to expose its delete tool only to the company's own desktop client. His plan is to check the client name that arrives with each request and unlock the tool when the name matches.

The Model Context Protocol (MCP) specification 2026-07-28 advises against this. The `_meta` metadata fields `io.modelcontextprotocol/clientInfo` and `io.modelcontextprotocol/serverInfo`, which carry a name and version, are self-reported by the sender and are not verified by the protocol. They are intended for display, logging and debugging.

Implementations should not use them to change the behavior of the client or server, and should not rely on them for security decisions. The same warning applies to a client that trusts a server because of its `serverInfo`. Gareth keeps the client name in his logs and, since his server uses HTTP, turns to MCP's authorization framework for authentication and authorization.